A colleague's last day changes nothing about the tokens they created or deployed for a Claude Enterprise MCP (Model Context Protocol) tunnel, which keep working. Three actions follow a departure. Connect tokens that passed through their hands get replaced. An Owner revokes the setup token. After that revocation, someone reviews the tunnel's certificate authorities (CAs), since a setup token is what adds a CA to the tunnel. Separately, the team should keep track of expiry dates, because both tokens and certificates do expire.